**Q: When is it worth moving a Claude Managed Agents agent off the default model?**

When the job counts among the hardest long-horizon work. The default choice for an agent's model in Claude Managed Agents is `claude-opus-5-6`, and that is where a new agent config should start. The alternative is Claude Fable 5.2, with the model ID `claude-fable-5-2`, which is picked over the default for exactly that hardest long-horizon category.

The model is part of the agent config, next to the tools, skills and system prompt, so the decision is made for each agent. You can keep most agents on `claude-opus-5-6` and assign `claude-fable-5-2` only to the one whose work fits that description.